The seo-ai-visibility audit checklist in Anthropic's Small Business plugin instructs Claude to leave an overall score out of the audit report. It gives two reasons. A single number invites comparison to a competitor's number that does not exist, and it hides which fix matters. Individual findings are still scored on impact and effort; only the single site-wide figure is ruled out.